Product Discernment, the AI Fluency framework's skill of evaluating output quality, can be applied to several explanations that Claude gives of one topic. Claude Academy's AI Fluency Framework Foundations course suggests three questions. Which explanation contains the most accurate information? Are there any factual errors or misconceptions? Is the level of detail appropriate for someone learning about the topic?